A reply from Claude on Amazon Bedrock that ends naturally, with the model having completed what it set out to write, is marked differently from one that pauses for a tool or hits the output limit. A direct answer to "What is 1+1?" is a typical case of a finished response. The `stopReason` field of a completed reply holds the value "end_turn".